# Five misconceptions about rejected fallback credit tokens

Fallback credit (beta on Claude Platform, header `fallback-credit-2026-07-01`) lets an application send a refusal's token with a retry on another model, so that the retry is billed at cache read prices. These beliefs lead to faulty recovery code.

**"Rejections are routine."** Most retries redeem the token on the first try. A rejection is the unusual case.

**"A 400 error ends the conversation."** When the Claude API rejects a token-bearing retry with a 400 error, the application sends a simpler retry, and then a simpler one if needed, so the user still gets an answer. The limit is that server tools must not run twice.

**"Any error means I should simplify."** Only a 400 error does. A 529 error saying that redemption is temporarily unavailable leaves the token intact, and the SDK retries that request without help.

**"A missing prefill flag means no continuation."** The field `fallback_has_prefill_claim` in `stop_details` governs whether to continue the partial response, and some cloud platforms can leave it out. Only an explicit `false` rules out the attempt. In Python:

```python
# Wrong: skips the continuation when the flag is absent
if details.fallback_has_prefill_claim: ...

# Right
if details.fallback_has_prefill_claim is not False: ...
```

**"Dropping the token is always a safe last resort."** A retry with no token would run server tools again. When the refused response contains `server_tool_use` or `mcp_tool_use` blocks, that retry is left out, and the 400 error from the last token-bearing attempt reaches the application. The application can then show the cost or ask the user before running the tools again.